**Q: We created a Claude skill before adopting Terraform. I believe I can bring it under management with a plain `terraform import` and its ID. Is that so?**

Yes. The `anthropic_beta_skill` resource in the Anthropic Terraform provider supports import, and the identifier it takes is the skill ID. Pass the resource address and the ID to the `terraform import` command:

```shell
terraform import anthropic_beta_skill.example_beta_skill '<skill_id>'
```

Replace `example_beta_skill` with the name of your resource and `<skill_id>` with the ID of the existing skill. When writing the resource's configuration, declare every file of the skill in a `file` block, because a new version contains only the files declared in the resource.